**What kinds of migration does Claude Managed Agents cover, and does it matter which cloud I'm on?**

Two starting points have a migration path into Claude Managed Agents (beta). The first is a custom agent loop that you built on the Messages API. The second is an agent built with the Claude Agent SDK. There is also guidance for moving an existing agent to a new model.

The platform matters in one case. On Amazon Bedrock, parts of the general migration guidance do not apply as written, so Bedrock users should read the Claude Managed Agents for Amazon Bedrock guide before they begin changing code.